**Fields in a `.jsonl` Message Batch result**

`.jsonl` results from the Claude Message Batches API place one valid JSON object on each line, and each object is the result of a single request. A line has a `custom_id` and a `result`. When `result.type` is `succeeded`, `result.message` carries fields such as `id`, `role`, `model`, `content`, `stop_reason`, `stop_sequence` and `usage`, which holds `input_tokens` and `output_tokens`. Abbreviated, a line is shaped like this:

```
{"custom_id":"my-first-request","result":{"type":"succeeded","message":{...}}}
```